**Q: I'm new to Claude and my company uses Microsoft Foundry hosted on Azure. My agent's conversations get very long. What model should I pick if I want the API to shrink the history for me?**

Choose one that supports threshold compaction, the feature where the API replaces older context with a summary after input tokens reach a threshold you set. On Microsoft Foundry (hosted on Azure) it is in beta through the Messages API for seven models: Claude Opus 5.5, Claude Opus 5, Claude Opus 4.8, Claude Sonnet 5.6, Claude Sonnet 5.5, Claude Sonnet 5 and Claude Haiku 5.5. You opt in with a `compact_20260112` edit in `context_management.edits` and the `compact-2026-01-12` beta header.